# Choosing an MCP extension by need and maturity

Model Context Protocol (MCP) extensions are optional additions beyond the core protocol. Each sits at one of three stages: Experimental, Beta or Stable. This guide matches several needs to the Beta or Experimental work that addresses them.

**A client must learn about a server before connecting.** MCP Server Cards, an official extension in `modelcontextprotocol/ext-server-card`, provides HTTP discovery of a server's metadata ahead of any connection. It is in Beta, and whether it is headed for Stable or for the core specification has not yet been stated.

**An application must hear about changes in an upstream system.** MCP Events, an official extension in `modelcontextprotocol/ext-events`, offers subscriptions to upstream events, delivered by polling, push or webhook. It is also in Beta with no stated destination.

The remaining needs are covered only by Experimental repositories, whose designs may change or disappear:

| Need | Repository |
| - | - |
| Intercept, validate or transform operations such as tool calls and resource reads | `experimental-ext-interceptors` |
| Offer several variants of one server and let the client choose | `experimental-ext-variants` |
| Annotate tools with action metadata and trust (draft annotations) | `experimental-ext-tool-annotations` |
| Move files between a client and a tool out of band | `experimental-ext-file-uploads` |
| Go beyond a single read of a Resource, such as listing, search and writes | `experimental-ext-filesystems` |

Whichever extension fits, it does nothing until the developer turns it on. MCP extensions are disabled by default and need explicit opt-in at the Experimental, Beta and Stable stages alike.